Sofia keeps a spreadsheet of the tooling behind each repository her team clones, so that build machines have the right things installed. A teammate has added a new row for an email search sample and left the tooling column blank.

The row refers to the email-agent demo in the anthropics/claude-agent-sdk-demos repository. For version 1.0.0, dated 2025-08-01, the build system had three parts: a TypeScript configuration, a setup for the Jest testing framework, and an npm package configuration. The TypeScript configuration went with the release's TypeScript implementation, and the Jest setup went with the test suite it included. Sofia fills the column with TypeScript, Jest and npm, and notes the version and date beside it, since those entries describe that first release.